`/workspace` is the working tree given to Claude when it acts as the demo assistant for the webhook-started providers in claude-quickstarts. Claude is also told where its tools execute, namely in a self-hosted sandbox, described as "a fresh per-session sandbox on the user's own cloud provider". Both pieces of information reach the agent's model, `claude-opus-5-5`, through the system prompt written in `managed-agents/self-hosted-sandboxes/webhook-demo/agents/webhook-demo.md`, the file that defines the webhook-demo agent.